**What are the three values in the Files API upload tuple?**

*Beginner question. I see `file=(something, something, something)` in Anthropic Python SDK examples and can't tell what each slot means.*

In order, they are the filename, the file object opened in binary mode, and the MIME type, which is `application/pdf` for a PDF. The call returns an object whose `id` attribute is the `file_id` that your `document` block needs:

```python
import anthropic

client = anthropic.Anthropic()

with open("/path/to/document.pdf", "rb") as f:
    file_upload = client.files.upload(file=("document.pdf", f, "application/pdf"))

document_block = {
    "type": "document",
    "source": {"type": "file", "file_id": file_upload.id},
}
```

File sources depend on the platform. Amazon Bedrock and Google-managed Claude Models on Google Cloud accept only base64, while Microsoft Foundry requires a Hosted on Anthropic deployment.